**Q: I help maintain an open-source library and I'm curious: had Anthropic done anything for open-source security before its $35 million fund?**

It had, through Project Glasswing, the program that gave Claude Mythos Preview and its successor Claude Mythos 5 to a small group of organizations securing critical software. By Anthropic's account on August 21, 2026, it made $4M in direct donations to open-source security organizations through that project. It also provided credits to the open-source security foundations in the program, helped scan and patch widely used projects, and supported coordinated vulnerability-fixing efforts like Akrites and Gold Eagle. Anthropic said the new Defender Advantage Fund (0xDAF), with $35 million in Claude credits, builds on that work.